A protocol writer new to drug trials reaches the part of her draft about participant harm and wants to put an introductory paragraph directly under the main heading. She is working from FDA-Clinical-Protocol-Template.md, the template in the clinical-trial-protocol skill of Anthropic's anthropics/healthcare GitHub repository.

The template tells her to leave that spot empty. Section 8.3, "Adverse Events and Serious Adverse Events", carries the instruction: "No text is to be entered in this section; rather it should be included under the relevant subheadings below." Her content belongs in the subsections, such as 8.3.1 Definition of Adverse Events (AE) and 8.3.2 Definition of Serious Adverse Events (SAE). Each of those two ends with an `<Insert text>` placeholder. She keeps the 8.3 heading, deletes the italic instructions beneath it, and writes her definitions under 8.3.1 and 8.3.2.